**Q: I have an Admin API key, so that should be enough to edit a federation issuer in the Claude API, right?**

It isn't. Admin API keys are not accepted by Update Federation Issuer (`POST /v1/organizations/federation_issuers/{federation_issuer_id}`), the Claude API endpoint that edits an external OIDC identity provider your organization trusts. The endpoint requires an OAuth access token carrying the `org:admin` scope. You can get one in two ways. The first is to log in with that scope:

```bash
ant auth login --scope org:admin
```

The second is to obtain the token through a workload identity federation rule. Either way, pass it in the `Authorization: Bearer` header. For an issuer that backs a rule with a scope other than `workspace:developer` or `workspace:inference`, you may also need a Console session.